Getting a Poptin email campaign ready involves a connection, content and an audience. The connection can be made with OAuth. The content can be a newsletter or promotion draft that uses a saved template or imported custom HTML. For the audience, there is a preview of eligible subscribers, segments that can be reused, and contact properties to manage. All of these tasks are covered, by the account of its own Claude marketplace listing, in the plugin Email Campaigns - Automations.app.